Turning a saved goal into a plan is easier when the app hands over the starting prompt. An app built with Claude can generate text for a future Claude conversation, already containing the item's name and the description its user wrote, followed by a request for research help. The user copies that text into a new chat. In Claude Academy's bucket list example, this is triggered by a button on every saved card labeled "Make this happen".